An admin at a music school clicked Reviewed on an information-only control on Claude's Security posture page, then searched the school's log store for "reviewed" and found nothing. The developer who maintains the log import suspects a dropped event.

The search term is the more likely culprit. The Activity Feed of Claude's Compliance API reports attestations in `org_security_control_attestation_updated` activities, whose `status` field holds the attestation's value:

| `status` | Value on the page |
| --- | --- |
| `completed` | Completed |
| `accepted_risk` | Accepted risk |
| `control_failed` | attested as Failed |

On an information-only control, Reviewed is recorded as `completed`, so that is the string to search for. When an attestation was cleared, `status` is absent altogether, and the import should handle a missing key or `null` the same way. Any `status` value outside the table should be passed through unchanged.